A half-finished product description should not be saved as though Claude had completed it. With the Anthropic PHP SDK this risk exists because a Claude API stream may stop before its message is done. When the events have been collected in a `MessageAccumulator` (the SDK's helper for building the final message), place a test ahead of `$message = $accumulator->message();` that throws `new RuntimeException('The stream ended early')` if the accumulator's `isComplete()` method returns false.